**In-chat instructions in Claude**

An in-chat instruction is one typed as a message in a Claude conversation, for example:

```
From now on, any answer you give me should be in the form of a table.
```

Questions asked afterward in that same chat should get a table. The instruction likely does not reach a new chat that is started with memory turned off, so the same question asked there will probably come back in another form.